# Timeline: one end customer's first months on a promptable EFS offering

This walkthrough follows a fictional company, Harbor Freightworks, as it signs up with a vendor whose promptable offering includes Enterprise Frontier Safeguards (EFS). Harbor is the vendor's end customer, meaning a customer to whom the vendor offers EFS.

**Before the first request.** The vendor checks Harbor's eligibility. A promptable offering can provide EFS only to eligible end customers, and they must be eligible when first served. Harbor qualifies. Had it not, the vendor could still have served it, with standard data retention and human review.

**Setup day.** Harbor gets a user profile of its own. Promptable offerings use a single profile per end customer and never place their traffic under a shared one. The vendor also asks whether Harbor serves Claude to its own customers, because such an end customer has two profiles. Harbor doesn't, so it has one.

**Go-live.** Harbor's requests run through the vendor's external organization, the one used for all end customers and kept apart from the organization the vendor's staff use internally. On Amazon Bedrock the vendor would use a separate account instead, and on Claude Models on Google Cloud (Google managed) a separate project.

**Day 40.** The vendor finds it has to move Harbor to a different user profile. Profiles shouldn't change, but a needed change is permitted, and this is Harbor's first.

**Day 55.** Someone proposes another move. The vendor declines, since that would put two changes inside one 30-day period and the limit is one.